**"Contact your administrator" when publishing a design system**

A user in standalone Claude Design on an Enterprise plan can make design systems, edit them, and use any that are published, yet see a note pointing to their administrator when they try to publish one, set the default, or delete one. That note appears when the organization has reserved those actions and the user doesn't hold the Claude Design Admin permission.